**`permissions.blockReadsOutsideWorkingDirectories`, `--restricted`, and attachments**

The Claude Code setting `permissions.blockReadsOutsideWorkingDirectories` and the `--restricted` flag each refuse Claude's file reads at certain paths, and the refusal extends to attachments. While the setting is on, or during a `--restricted` session, an attachment is left out of the conversation when it comes from a path where that setting or flag refuses reads. The attachments affected are `@`-mentioned files and directories, images pasted by path, changed files that Claude Code re-reads, and context shared by a connected IDE.